**Tool runner: iterate it or run it to the end**

The tool runner, the beta feature of Anthropic's SDKs that executes Claude's tool requests automatically, offers two styles of use. In the first, you loop over it and receive every message from Claude as the run progresses, intermediate ones included. In the second, you let it finish and take the final message directly, as with `runner.until_done()` in Python or `await runner` in TypeScript. The second style fits when the intermediate messages are of no use to you. Java has no such shortcut, and Ruby's `run_until_finished` returns all messages.